**Design note: warming the tool definitions of a travel assistant on `claude-opus-5-6`**

Our assistant sends an identical `tools` array to the Claude Messages API on every call. We cache that array and load it before the first traveler arrives.

**Breakpoint.** A `cache_control` marker on the last tool caches that tool and every tool above it as one prefix, so `get_weather` needs no marker of its own. This is the pre-warm request body:

```json
{
  "model": "claude-opus-5-6",
  "max_tokens": 0,
  "tools": [
    {
      "name": "get_weather",
      "description": "Get the current weather in a given location",
      "input_schema": {
        "type": "object",
        "properties": { "location": { "type": "string" } },
        "required": ["location"]
      }
    },
    {
      "name": "get_time",
      "description": "Get the current time in a given time zone",
      "input_schema": {
        "type": "object",
        "properties": { "timezone": { "type": "string" } },
        "required": ["timezone"]
      },
      "cache_control": { "type": "ephemeral" }
    }
  ],
  "messages": [{ "role": "user", "content": "warmup" }]
}
```

**Sequencing.** The service sends this request at startup and holds user traffic until the response returns. A scheduled job may repeat it later.

**Fields kept out of the pre-warm.** It sets no `tool_choice` of `{"type": "any"}` or `{"type": "tool", ...}`, no `stream: true`, no `thinking.type: "enabled"` and no `output_config.format`. Any one of these implies output that zero tokens cannot supply, and the API answers with an `invalid_request_error`. Thinking configuration and `output_config.effort` must still match real traffic, or the entry written may never be hit.

**Rejected alternative.** Adding the warm-up to our nightly Message Batches job does not work, because batches reject `max_tokens: 0`. Time-to-first-token is irrelevant to batch processing, and the entry would likely expire before any follow-up request.

**Verification.** The request that first writes the cache reports the token count of all tool definitions in `cache_creation_input_tokens`. Requests that follow within the cache lifetime show the same tokens in `cache_read_input_tokens`.